Halfway through drafting a reading quiz with AI, a third-grade teacher notices that the questions are too hard. She goes back and rewrites her request, then decides to write two of the questions herself. She worries that she has done it wrong, because she expected a tidy checklist that is completed once, in order.

Claude Academy's course AI Fluency for K-12 Educators treats this kind of movement as normal. Its four Ds, which are Delegation, Description, Discernment, and Diligence, play out dynamically in practice. The educator adjusts and course-corrects the way real work actually goes. The video in the lesson "Tying it all together" shows this on a real teaching task, and the lesson's debrief asks educators to note where they looped back or changed course. Her revised request and the two questions she took back belong in that note.